A 400 error on a Claude API request that uses the server-side fallback beta (header `server-side-fallback-2026-07-01`) can come from mixing model generations with strict tools. Check three things on a request that carries a schema. Is the requested model Claude 5.5 or earlier? Does the request include a strict server tool that isn't code execution? Is one of the models chosen to take over after a refusal later than Claude 5.5? With all three true, the error follows from that later model's entry in `fallbacks`.